Two Java services at a bike-share company call Claude, one on an older major release of the client library and one set up recently. The operations lead wants both speaking the same dated edition of the API and can't find where that date was chosen.

Each request to the Claude API uses an API version. With the Anthropic Java SDK, that version is whichever was current when the SDK's major version was released. The way to move to a new API version is therefore to upgrade to a new major version of the SDK. Version 3.0.0 was the first to use `2026-10-21`, so the older service reaches it by moving to a 3.x release:

```kotlin
implementation("com.anthropic:anthropic-java:3.27.0")
```

Any add-on artifact, such as `anthropic-java-mcp`, should use the same version number. The guide "Migrating to API version 2026-10-21" describes how to upgrade.